# Decision guide: does your organization need user profiles on the Claude API?

A user profile is a record that lets Anthropic tell one of your customers' Claude API traffic apart from the rest of your traffic. The customers who use Claude through your product or platform are called end customers. To decide whether you need user profiles, ask who the requests are for.

**The requests are only for your own company.** You don't need user profiles. When nobody but your company uses Claude, there is no end-customer traffic to separate.

**The requests come from your app's users through a support chatbot.** Those users are end customers. Their conversations reach Anthropic under your organization, because Anthropic ties each request to the organization that calls the API. It makes no difference that your chatbot carries your brand and its users never see the name Claude.

**You resell API access to developers, for example through a gateway.** The developers are end customers as well, and their calls count as arriving under your organization.

The chatbot and the gateway share an exposure. If you run either one without user profiles, what one end customer does can result in a restriction or a ban on your whole organization.

**You use Claude through a cloud platform.** Start with Anthropic's guidance on using user profiles on a cloud platform. If you also plan to offer zero data retention (ZDR) to your end customers, ask your account team whether you can before going further.